**I'm new to Claude and building a coding agent that runs for a long time. What is Claude Opus 5.5, and does it cost more than Claude Opus 5?**

It costs less. Claude Opus 5.5 is priced at $4 / $20 USD per MTok (million tokens), while Claude Opus 5 is $5 / $25 USD. Anthropic launched it on September 22, 2026 as a model for long-running agentic coding and knowledge work, which matches what you are building.

The model ID to put in your requests is `claude-opus-5-5`. Its main specifications are:

- a context window of 1M tokens
- a maximum output of 128k tokens
- always-on adaptive thinking

"Always-on" means that thinking can't be disabled on Claude Opus 5.5. You adjust how deeply it thinks with the effort parameter.